**What do I set up before asking Claude in Chrome to log calls?**

*First time trying this. I've got the extension installed on my paid plan. Anything else to do before I ask it to log today's sales calls?*

Sign in to both Google Calendar and Salesforce in Chrome. Claude in Chrome moves between the two sites using your existing browser sessions, so both logins have to be in place before you start. With those sessions active, Claude can read the meetings on your calendar, look up the attendees as Salesforce contacts, and create activity records for the calls. There is no integration to configure, so once both sites are signed in you can send your request.